**Q: I'd love for my Claude Code plugin to include a dedicated security reviewer that Claude can hand work off to. What's that called and how do I define it?**

That is a subagent: a separate assistant with its own instructions and its own context window, to which Claude can delegate a task. Every Markdown file under the plugin's `agents/` folder defines one. Here is `agents/security-reviewer.md`:

```markdown
---
name: security-reviewer
description: Reviews code changes for security issues. Use after edits to authentication or input handling.
model: sonnet
---

You are a security reviewer. Read the changed files and report injection, authentication, and secrets-handling risks.
```

The frontmatter names the agent, says when to use it and, here, sets `model: sonnet`. The text below the frontmatter is the subagent's system prompt.